**I have the `developer` role in our Claude Console org, which lets me manage API keys. Why isn't that enough to get a Console Admin API key?**

Managing API keys is a separate permission from provisioning Admin API access. In a Claude Console organization, you need the `admin` organization role to create a Console Admin API key, which starts with `sk-ant-admin...`. Signing in with the `org:admin` scope requires that role as well, so as a `developer` you can't obtain an `org:admin` access token either. The `developer` role covers the playground and API key management, while `admin` includes those permissions and adds user management. These rules are for Claude Console organizations; a Claude Enterprise organization uses an Enterprise Admin API key instead.